**Q: How does the math-olympiad verifier catch a proof that proves too much, or one that just goes in a circle?**

Two numbered checks cover these failures in the math-olympiad skill from anthropics/claude-plugins-official, where a fresh verifier agent attacks each proof with specific patterns.

Pattern #4 asks whether the theorem specializes to a famous object, such as ζ or quadratic reciprocity, and proves something open about it. If it does, the skill treats that as a sign of a gap in the proof.

Pattern #18 handles circularity. The verifier takes the proof's own intermediate identities and substitutes them into any "remaining gap". When that substitution recovers the original claim, the argument is tautological.